**Questions a Windows developer asks about the `ant` CLI**

*What is `ant`?*

It is a command-line tool for working with the Claude API from a terminal. Each API resource has a matching subcommand, and the tool can format its output, filter responses, and read input from YAML or JSON files.

*Can I use it on a Windows laptop?*

Yes. Install it inside Windows Subsystem for Linux (WSL) with the curl installer, which is the same command that macOS and Linux users run:

```bash
curl -fsSL https://platform.claude.com/install/ant.sh | sh
```

*A colleague installed it with Homebrew. Should I copy that?*

The Homebrew route, `brew install anthropics/tap/ant`, is the macOS alternative. Inside WSL, use the curl command above.

*How do I sign in?*

Run this command:

```bash
ant auth login
```

It starts an OAuth flow in a browser against the Claude Console. The credentials that come back are saved locally, and `ant` uses them when it calls the Claude API.

*Does it matter where I run my own code afterward?*

It does. If you signed in with the CLI inside WSL, run your code inside WSL too, so that the code finds that sign-in.

*Some of my work happens on a server with no browser. Is browser sign-in the only choice?*

No. The CLI can sign in on a host that has no browser, and it offers other ways to authenticate. Those options include Workload Identity Federation, an API key, and Google Cloud credentials for Claude Models on Google Cloud (Anthropic managed).